**Stopping untagged replies for a whole channel**

To have Claude stay silent in a channel unless someone tags it, send:

```
@Claude only respond when someone @-mentions you.
```

Claude confirms the change, which affects every member of the channel and not only the sender. Some organizations restrict who may alter a channel's settings; in that case the request goes to the person who manages Claude Tag for the channel. What the message changes is Claude Tag's Respond automatically setting, which can also be found in the channel's settings.